`sdk.dll` is the DLL of the Zoom Meeting SDK for Windows. According to the troubleshooting checklist in the Zoom plugin, which Anthropic's knowledge-work-plugins repository hosts, it has to be in the same directory as the executable or in PATH. The listed fix is to copy `SDK\x64\bin\sdk.dll` to the project's output directory. The checklist adds that the SDK architecture and the project architecture must match, with both set to x64.